**Q: The Python SDK throws on bad tool JSON, right? So with eager streaming I can trust `block.input` if nothing was raised?**

That's mistaken. Once a Claude API tool sets `"eager_input_streaming": True`, the server stops validating its input, and the Anthropic Python SDK raises `ValueError` only for JSON it cannot parse at all. Its tolerant parser can silently hand back a truncated or mistyped input, for example at an unescaped inner quote.

Validate each `tool_use` block before running the tool. For a `write_file` tool requiring `path` and `contents`, confirm that the input is a `dict` and both fields are strings:

```python
args = block.input
valid = (isinstance(args, dict) and isinstance(args.get("path"), str)
         and isinstance(args.get("contents"), str))
```

When `valid` is false, skip the tool and return a `tool_result` with `is_error` set to `True`.